**Can I adjust the compaction trigger midway through a thread?**

*Q: I set the trigger at 100,000 tokens when creating a Claude message thread, and now I'd like to raise it on the next continue request. OK?*

A: Keep it unchanged. On a message thread, the `compact_20260112` edit and the beta headers `message-threads-2026-08-12` and `compact-2026-01-12` are fixed fields. You send them with the create request, then repeat them identically on each later request, `trigger` included:

```json
{
  "context_management": {
    "edits": [
      {
        "type": "compact_20260112",
        "pause_after_compaction": true,
        "trigger": { "type": "input_tokens", "value": 100000 }
      }
    ]
  }
}
```

While input tokens stay below the trigger, the thread works as usual. Threshold compaction on threads is in beta on the Claude API, Claude Platform on AWS, and Claude in Microsoft Foundry.